**Row-level `starting_at` and `ending_at`**

`starting_at` and `ending_at` on a row of the Claude API's legacy Get Per-User Token Usage response (`/v1/organizations/analytics/user_usage_report`; Claude Enterprise plan, `read:analytics` scope) are RFC 3339 timestamps that bound the row's UTC time bucket. The start is inclusive, and the end is exclusive and equals the start plus one `bucket_width`. Both are null unless the request sets `bucket_width`, which accepts `"1d"`, `"1h"` or `"1m"` and makes the `ending_at` request parameter required.